"I typed all of these chats myself, so am I the one in charge of this account?" A history lecturer asked this after a semester of drafting seminar questions in the Claude account that his university gave him.

His account is a Claude for Education account, and its management rests with the university. The university's organization designates a Primary Owner, and that Primary Owner manages the lecturer's Claude for Education account and all data associated with it. The role covers both things, the account itself and the data tied to it. If the lecturer wants to know more about how his account is handled, Anthropic encourages him to contact his university's administrator or administrators.